**I never wrote an event loop. The SDK's session tool runner handles my Claude Managed Agents tool calls. Can I just enable async tools, and what governs parallelism?**

Upgrade first. Clients that serve calls through the session tool runner or through `EnvironmentWorker` have to be on the latest version before they use async tools, the beta setting under which the agent keeps working while its tool calls run.

For how many calls run at the same time, look at the `max_concurrent_calls` option that both of them have. It is spelled `maxConcurrentCalls` in TypeScript and `MaxConcurrentCalls` in Go. After the update, turn the feature on by setting `async_tools` to `{"type": "enabled"}` when you create the session, since the setting can't be changed later.